After a rough week for one of his holdings, a portfolio manager named Tomasz wonders whether his original argument for owning it still holds. His firm uses the equity-research plugin from Anthropic's anthropics/financial-services repository, and he wants to know what to type.

He can ask, "is my thesis still intact". That is one of the trigger phrases of the thesis-tracker skill, which maintains investment theses, the core arguments behind positions. The other listed triggers are "update thesis for [company]", "thesis check", "add data point to [company]" and "review my positions".

These phrases match the three uses the skill is meant for: updating a thesis with new information, reviewing the rationale for a position, and checking whether a thesis is still intact. Tomasz's worry falls under the third. If he had fresh news to record instead, "add data point to [company]" with the company's name would fit.